**Q: I want Claude Cowork to redo my interview synthesis every evening from a folder on my laptop. I can schedule it and shut the lid, right?**

Scheduling works, but not with a sleeping laptop. When a scheduled task uses a folder on your computer, that computer has to be on and awake, with the Claude desktop app open, so Claude can reach the files.

To create the task, open Scheduled in the sidebar or ask Claude. With a custom `/interview-findings` skill already saved, you could send:

```
Set up a scheduled task for weekdays at 6pm: check Research/Onboarding-Study-Q2 for new transcripts and re-run /interview-findings, updating the findings doc and noting which themes moved.
```

Each weekday at 6pm it then picks up new transcripts, updates the doc and notes which themes moved.